Simpler scaling and maintenance is the reason to run a remote Model Context Protocol (MCP) server over streamable HTTP with stateless JSON, as opposed to stateful sessions and streaming responses. A server that runs locally should use the stdio transport instead. This pairing of transport mechanisms with remote and local servers is recommended by the mcp-builder skill, found at `skills/mcp-builder/SKILL.md` in Anthropic's anthropics/skills GitHub repository.